**Claude Dashboards and Claude Motion: beta availability**

Claude Dashboards and Claude Motion are two products that Anthropic announced in beta on October 8, 2026. Claude Dashboards turns a company's data into a dashboard that stays current, and its beta is offered on paid plans. Claude Motion turns ideas into an animated explainer for a presentation, and its beta is offered on Team and Enterprise plans.